**Q: Can Claude Code run a prompt later, or on repeat, within the session I have open? And how would I see or cancel those?**

Claude Code handles this with session-scoped scheduled tasks, managed by three built-in tools. `CronCreate` schedules a prompt within the current session, either recurring or one-shot. `CronList` lists all session-scoped scheduled tasks, which shows you what is set up. `CronDelete` cancels a session-scoped scheduled task, and it identifies the task by ID. These three tools deal with tasks scoped to the session. Cloud scheduled tasks on claude.ai are a separate feature, which Claude Code manages with the `RemoteTrigger` tool behind the `/schedule` command.